A Docker Compose host with little free storage needs a look before self-hosted Claude Managed Agents is upgraded from 0.16.0 or earlier. Every session has a `/workspace` that usually remains through 7 idle days, and the disk must have room for all of them. Operators who want workspaces gone sooner can choose a shorter value, `3d` for example, and assign it in the `.env` file to `CMA_SANDBOX_WORKSPACE_KEEP`:

```
CMA_SANDBOX_WORKSPACE_KEEP=3d
```